A wine importer's agent already splits 250 producer spec sheets among helpers. The developer searches for configuration fields to control double-checking, crashes, deadlines and duration.

In Claude Managed Agents (beta), a dynamic workflow is written by the agent from what its prompt says, so the system prompt is where a run gets shaped. Four kinds of lines are available: a second-look review, a rule for failed agents, passing the date and time, and a time limit. Each is added only when the job calls for it and is worded for the agent's domain:

```text
Have a second agent review every spec sheet and look for what the first one missed.
One agent failing must not fail the run. List a sheet whose agent failed as not covered.
Take the current time inside the workflow and give the date and time to every agent.
Give the run a one-hour time limit.
```

The review line adds about one agent per sheet.